Leila handles internal communications and has been asked to write the email telling staff their work-email Claude accounts are joining the company organization. She needs to know what it must say.

For a Claude Enterprise domain claim, the notice goes out before the admin initiates the claim and covers these points:

- The date accounts on the company email domain move into the organization, and the 30-day window from that date.
- The choice: bring existing conversations and projects, or start fresh.
- A warning that custom skills and connected apps won't carry over either way, so people should save anything they rely on first.
- That a fresh account is the default when the window closes, and the personal account is deactivated.
- That a deadline reminder arrives by email and in the product.
- An admin or help channel for questions.